**Code review: a Managed Agents session that defers too much**

The submitted TypeScript creates a Claude Managed Agents session, a single run of an existing agent:

```ts
const session = await client.beta.sessions.create({
  agent: agent.id,
  environment_id: environmentId,
});
// TODO: later add a memory store, a spend cap and async tools
```

The call is valid, but none of the three items in the TODO can be added afterward.

**Memory store.** The `resources` array attaches files, GitHub repos or memory stores to the container at startup. Memory stores are accepted only when the session is created, and `resources.add()` will not take one. Put the store in `resources` on this call.

**Spend cap.** The `budget` parameter is a hard dollar limit on the session's spend, with the shape `{type: "limit", max_list_cost: {amount, currency}}`. A session that begins with a budget can have it changed or removed, but one that begins without a budget can never gain one. Watch the unit: `amount` is in cents, so `"500"` means $5.

**Async tools.** This setting is off when omitted and is also fixed at creation. Add `async_tools: { type: "enabled" }`, which new sessions should set, so that the agent can continue working and read messages while its tool calls run. It alters how the client answers tool calls, so review that handling in the same change.

**A smaller suggestion.** If the next step sends the first message straight away, pass it in `initial_events` instead. Those events are processed in order, and creation plus the first send become one request:

```ts
initial_events: [
  { type: "user.message", content: [{ type: "text", text: "Review the auth module." }] },
],
```